**Thread event lists and read order (Claude Managed Agents, beta)**

A thread's event list in a session with async tools doesn't promise that events become readable in sequence. If event B follows event A, the client might be able to read B before A is available. A client that reconnects and picks up after B could then never see A. To avoid that gap, list each thread's events from the start when looking for calls that still wait on you, rather than resuming from the last event you read.